A security analyst at a manufacturing firm suspects that staff are using AI tools nobody approved. A yearly survey told her little, and she needs to know what is connected right now, what it is doing and who set it up.

Shadow AI Discovery, a feature of Runlayer, answers those questions. Runlayer is an AI security and enablement platform powered by Claude, and "shadow AI" here means unsanctioned AI use. The feature detects that use continuously rather than at a single point in time. Its detection reaches down to individual MCPs, the connections agents use to reach other systems, and to individual tool calls. It also provides full user attribution, so each finding is tied to the person responsible, and the analyst knows whom to follow up with.